**Signing in with Claude: the protocol and its vocabulary**

Signing in with Claude lets a person use a Claude account to sign up for or sign in to your application. The feature is a Beta Service, so its endpoints, parameters, and behavior can change during the beta, and it might not be suitable for production use.

The mechanism underneath is Claude Platform OAuth. Every sign-in runs as an OpenID Connect (OIDC) authorization code flow with Proof Key for Code Exchange (PKCE), and Anthropic plays the part of the OpenID provider. The user approves a request on Claude's approval page, the browser comes back to your server, and your app ends up with a signed ID token.

Two references describe the details of this exchange. The first, "Sign-in scopes, tokens, and claims," lists the values used by sign-in requests and by ID tokens. It describes the content of a sign-in: what goes out in the request and what comes back in the token. The approval page shows the user that content in plain terms, namely an identifier for their account and, when the app requests them, their email address and name.

The second, "OAuth endpoints and parameters," deals with three subjects: the endpoints, client authentication, and errors. It describes how your app talks to Claude Platform OAuth.

A working login page depends on both. On each click of the Claude sign-in button, the app sends the user to Claude, trades the returned code for an ID token, and then finds or creates the account. Building the request and reading the token draw on the defined scopes, tokens, and claims, while the calls themselves draw on the endpoint reference.